The general counsel of a logistics firm already does much of his drafting and thinking in Claude, and he is tired of switching to another window whenever a question turns to a case, a law firm or what the department has paid. His company keeps those records in Brightflag. The Brightflag plugin in the Claude marketplace addresses this: it connects Claude to Brightflag so that users can interact with matter, vendor and spend data within Claude. Matters, vendors and spend are the three kinds of data the listing names. To get started, he opens the Brightflag page in the Claude plugin marketplace and selects "Add to Claude", which opens in a new tab. The listing's own instruction reads: "Connect to Brightflag to interact with matter, vendor and spend data within Claude."